Going from a failure count to the actual call takes two selections in the Claude Console session viewer, which Developers and Admins can use for Claude Managed Agents (beta). First pick a tool from those configured for the session's agents, shown with call counts, failures, and median duration. Then choose one of its calls to jump to it in the transcript. This path begins on the Tools tab of the Inspector side panel.